A consultant who belongs to several Claude organizations tries to link one of them to a sales-call summarizer. The attempt fails with `access_denied`, and the product's generic handler offers her no next step. In the logs, the developer notices that the description differs from the usual text.

Claude Platform OAuth linked billing (beta, on the Claude API) usually pairs `access_denied` with the `error_description` `the user declined the request`, which can't identify the cause. The other wording is specific: `the request cannot be approved for this organization` means that the organization the person selected can't approve the app.

The summarizer can branch on that text. When it appears, the product should ask the consultant to select another organization, and send her back to approve with a new pushed authorization request. The failed attempt made no connection to the app's user profile.